Sprint planning at a crane-rental company has one vague card: "Get the quote assistant talking to Claude using its existing machine identity." SPIRE, the SPIFFE reference implementation, is already running there with its OIDC Discovery Provider, the helper that publishes the trust domain's signing keys. The developer wants to split the card into real tasks.

Workload Identity Federation for the Claude API asks three things of the SPIRE side in that situation:

1. Set `jwt_issuer` on SPIRE Server so that it matches the discovery URL.
2. Create a SPIRE registration entry for the quote assistant, the workload that calls the Claude API.
3. Give the assistant a way to fetch a JWT-SVID, the signed token carrying its identity, with the audience `https://api.anthropic.com`.

Registering the federation issuer and federation rule with Anthropic is separate work, done outside SPIRE.